During a permissions review, a security analyst named Wen asks which identity fetches the coding agent's container image and which one can read a stored secret. The deployment is the Claude Code Agent CDK stack from Anthropic's riv2025-long-horizon-coding-agent-demo repository, built for the AWS re:Invent 2025 demo and since archived. According to its infrastructure README, the stack creates two IAM roles: an Execution Role and a Task Role. Wen's answer is the Execution Role, which pulls images and writes logs. It has `AmazonECSTaskExecutionRolePolicy` and the `secretsmanager:GetSecretValue` permission; Secrets Manager is where the stack stores the Anthropic API key. The Task Role, by contrast, holds the container's permissions. The repository's archive notice advises reviewing the IAM policies against one's own threat model before deploying to any account that holds real workloads or data.